**Q: I only edit the last line of my top-level `system` prompt between turns, and the messages don't change at all. Those old turns are still cached, aren't they?**

They aren't. The Claude API renders a prompt in the order `tools`, then `system`, then `messages`, and prompt caching matches the exact bytes of that prompt from the beginning. The last line of `system` therefore still sits ahead of the first conversation turn. Once it changes mid-conversation, every turn that was previously cached gets processed again without the cache, even though the turns themselves are identical.

Keep top-level `system` byte-identical instead. On models and platforms that support it (Claude Opus 5 is one such model, Claude Sonnet 5 is not), append the new instruction to `messages[]` as `{"role": "system", "content": "..."}`, which sits after the history.